Three pages, meaning on-call alerts, fire inside half an hour in the fictional scenario of Anthropic's "Ship Your First Managed Agent" workshop, and at first it is unclear whether they are one problem or three. The team has a convention for counting: each root cause gets a single incident. When a pair of pages traces back to the same cause, they become one write-up, and the second is recorded as a symptom. This rule comes from the workshop's postmortem conventions file, `memory-seed/postmortem-conventions.md`, in anthropics/cwc-workshops.